**We're on Enterprise and I want a team lead to pick the model and repos for their own Slack channel. How do we delegate that in Claude Tag?**

Make them a channel manager for that channel, a role available on the Enterprise plan. An Owner can name channel managers. A Claude Tag admin can as well, but only if that admin's role also sets **Identity & Access** to **Can manage**.

Once named, the lead gets extra editable cards on the channel's Configure page, the claude.ai page linked from the footer of Claude's channel replies. The **General** tab gains the channel's default model, and the **Tools and access** tab gains **GitHub repositories** and **Access bundles**.